An HTTP 400 response to a request for a skill's versions on the Claude API may include a specific code in its body. A client finds it by reading `error.details.error_code`. For List Skill Versions, `GET /v1/skills/{skill_id}/versions`, two codes are listed with that status: `organization_on_hold` and `claude_code_key_creator_not_member`. Error handling should also allow for the API's general HTTP errors, since every method can produce those too.